**Q: "Client toolset": what is that, and can I add my own tool to one or rewrite a description?**

A client toolset is a single entry in the Messages API `tools` array that declares a fixed set of member tools. Claude Platform has two: computer use (`computer_toolset_20260801`) and browser use (`browser_toolset_20260801`). Anthropic defines the members' names, descriptions and input schemas, so you can't add or reword them, and new members arrive only with a new dated `type`. Your application runs every call.

The entry takes no `name`, because the dated `type` fixes the member names:

```json
{ "type": "computer_toolset_20260801" }
```

Three fields are optional: `configs`, which adjusts individual members; `cache_control`, set on the entry only; and `allowed_callers`, which accepts only `["direct"]`.